**Artifact MDM keys added in Claude Desktop v19.9903.0**

`artifactsDesignSystemsEnabled`, `artifactsClaudeEnabled` and `artifactsConnectorsEnabled` are boolean MDM keys that Claude Desktop v19.9903.0 added on 2026-12-10. The first allows design systems and was beta in that release; it left beta in v19.28495.1 (2026-12-15). The second allows Claude in artifacts, and the third allows artifact connectors. In JSON configuration for non-MDM users or Bootstrap, all three go under `artifacts`, with `<boolean>` standing for the value:

```json
{
  "artifacts": {
    "designSystems": {
      "enabled": "<boolean>"
    },
    "claudeEnabled": "<boolean>",
    "connectorsEnabled": "<boolean>"
  }
}
```